# Who deleted it? User deletion and API deletion compared

Content in a Claude Enterprise organization can be deleted by a user in claude.ai or by a call to the Compliance API. What the API shows afterward depends on which happened.

## When a user deletes

A user-deleted chat is still listed, with `deleted_at` populated, an empty `name`, and messages returned without their content. A classic project (one that bundles chats) behaves similarly: it stays in the list and has `deleted_at` set.

Projects in the new projects experience, where Claude runs the work in remote sessions, are the exception. Once the user deletes one, neither the project nor its files are returned by the API, and its sessions go with it.

## When the API deletes

Four endpoints delete this content:

- **Delete chat** takes the chat, its messages and any files attached to them.
- **Delete file** serves chat files and project files alike.
- **Delete project document** removes a single project document by ID.
- **Delete project** removes an entire project.

Unlike a chat that a user deleted, a chat removed by Delete chat leaves no listed entry, and restoring it is impossible. For a chat in the unified Claude experience, which can continue in a session in the cloud, the call also deletes the cloud sessions started for that chat. Its reach ends there: sessions launched by those sessions survive.

Two warnings cover all four endpoints. A successful delete is permanent, with no recovery window. It is also not always complete; for instance, code artifacts that Claude created in a chat remain after the chat is deleted.

## Who can call them

The Compliance Access Key must hold `delete:compliance_user_data`. That scope is granted at key creation, apart from `read:compliance_user_data`, which covers retrieval.